An application that sends text and images, expects text back, and needs room for 1M tokens of context fits the limits of Claude Sonnet 5.6 (`claude-sonnet-5-6`). A response from this model on the synchronous Messages API tops out at 128K tokens. For planning around what the model knows, one date covers two measures: training data ends in October 2026, and Claude Sonnet 5.6's reliable knowledge cutoff falls in that same month.